**IP-filtering firewalls in front of a Cowork collector**

A firewall that filters requests by IP address can stand between Cowork cloud sessions and the OpenTelemetry collector meant to receive their monitoring events, a feature of Team and Enterprise plans. Cloud session events are sent from Anthropic's servers and not from users' devices. The firewall's rules should therefore admit every one of Anthropic's outbound IP addresses, not a subset of them.